**Most of my board paperwork is unexciting: option grants, bank signatories and so on. Which actions does the claude-for-legal written-consent skill count as routine?**

The skill, in Anthropic's corporate-legal plugin, lists seven kinds under "Routine — direct precedent likely". They are officer appointment or removal; equity grants (option, RSU or restricted stock) to existing plan participants; bank account authorization or a signatory update; approval of a contract below a material threshold; annual authorization resolutions, such as tax matters and benefits plans; intercompany loan or services agreements at arm's length terms; and a change of registered agent or registered office. The qualifiers matter. Equity issued to a new investor, for example, falls in the skill's review-flag category for major one-off actions instead.